**What belongs on next year's maintenance calendar**

The lead of an interior design quoting tool is listing predictable upkeep for the coming year. The team also plans to replace the identity that its back end runs as. Design studios pay for their own Claude usage through Linked billing, part of the Claude Platform OAuth beta.

For each studio whose connection has a refresh token (the studio approved `offline_access`), two foreseeable events require linking the studio again, meaning an unlink followed by a new approval:

* **The refresh token approaches expiry.** It expires after 1 year, so the relink should happen when that date is close.
* **The app's operator service account changes.** This triggers a relink only for studios whose OAuth tokens the app uses.

Each relink pauses billing through the connection from the unlink until the new code exchange succeeds, so both events deserve scheduled slots.